When an Anthropic reviewer manually opens a customer's retained prompt or response content, the internal tool used for the view emits an event, because Anthropic instruments the tools that can reach such content. For an organization that has Access Transparency turned on, and for content within that feature's coverage, the view lands in the Compliance API Activity Feed. To find these views in the feed, look for activities named `anthropic_access`.